Three codebases make up an online auction house: a TypeScript storefront server, a C# billing app and a Go bidding engine. Each group has its own homemade wrapper for asking Claude to write lot descriptions and notices, and the lead wants ready-made client libraries instead. An Anthropic SDK exists for each of the three languages, and each installs with that language's own tooling:

```bash
# TypeScript
npm install @anthropic-ai/sdk

# C#
dotnet add package Anthropic

# Go
go get github.com/anthropics/anthropic-sdk-go/v2
```

The package names differ, so they are worth copying exactly. On npm the package is `@anthropic-ai/sdk`, for .NET it is simply `Anthropic`, and the Go path ends in `/v2`. Each command runs inside an existing project; the Claude API quickstart creates one first with `npm init -y`, `dotnet new console` or `go mod init`.